**What is inside the token Claude sends to my authorization server?**

Priya builds a project-tracking connector, and her customers want staff connected without consent screens. That is Enterprise Managed Auth, available on Claude Team and Enterprise plans. Claude sends her authorization server a signed JWT called an identity assertion. A Claude-issued one decodes like this:

```json
{
  "iss": "https://identity.anthropic.com/issuers/<issuer-id>",
  "sub": "abcdefghijklmnopqrstuvwxyz",
  "email": "alex@example.com",
  "aud": ["https://auth.example.com"],
  "client_id": "your-registered-client-id",
  "resource": "https://mcp.example.com",
  "scope": "read write",
  "aud_tenant": "your-tenant-id",
  "iat": 1790000000,
  "exp": 1790000045,
  "jti": "ABCDEFGHIJKLMNOPQRSTUVWXYZ"
}
```

Here `aud` holds her authorization server's issuer. Her parser can't treat every field as mandatory. When the customer's identity provider issues the assertion instead of Claude, `email` and `resource` may be absent and the lifetime may differ. Both kinds can omit `scope` and `aud_tenant`.